**Causes of a refused or failed publish in Claude Code**

A stray `U+FFFD` replacement character is enough to stop Claude Code from publishing a page to claude.ai, and content that can't be decoded as text has the same result. A file on a path naming a network host gets turned away before anything in it is read, although Windows has a mapped-drive exception to that rule. These are the file type and location constraints on Claude Code artifacts, which Claude publishes in HTML form.